**Q: I run marketing and have never written a line of code. I assumed Anthropic's Virtual Claude Workshop was really for developers. Am I wrong?**

Yes, you're squarely in the intended audience. Anthropic aims the Virtual Claude Workshop, which it presents with Tenex, at business leaders whose days are spent in documents, spreadsheets, decks and workflows that cross several tools. The functions it names are Finance, Operations, Marketing, HR, Legal and Sales, so a marketing lead is on the list. Anthropic describes the workshop's focus as three things: the product, the people who build it, and the work that attendees do every week.